An equity research analyst spends most of his day in spreadsheets and tracking market moves. He has read descriptions of AI tools for finance, but he wants to watch one operate before raising the idea with his manager.

"Advancing Claude for Financial Services," an on-demand webinar on claude.com, includes live demonstrations in three areas: real-time market intelligence, native Excel workflows, and autonomous execution capabilities. The first two match his daily work closely. According to Anthropic's description, viewers see Claude's specialized financial intelligence and capabilities in action, addressing actual challenges faced by teams across the financial services industry. Because the webinar is on demand, he can open it at https://claude.com/resources/webinars/claude-for-financial-services and watch the demonstrations when it suits him.